**I administer the Console with one Claude account but want to test with a personal Pro account. How do I get the second one onto the test page?**

**Answer:** Use the link option. In the Claude Console, go to your OAuth app's **Settings** tab and find your connector under **Connectors**. Open the row's menu, select **Copy test link**, and open that link as your Pro account.

The **Test sign-in** button on the same row is the other route, and it opens the page as the account you use in the Console. Both lead to the claude.ai test page for sign-up from your connector, the beta feature that offers **Continue with Claude** in a dialog box.